**`mcp-client` beta headers**

Beta headers that begin with `mcp-client` belong to the MCP connector, the Messages API feature that connects Claude to remote Model Context Protocol servers. Each one turns on a different version of the connector; examples are `mcp-client-2026-11-21`, `mcp-client-2026-09-15` and `mcp-client-2025-11-20`. Choose a single one that your platform accepts and put it in the `anthropic-beta` HTTP header, along with any beta names that other features in the request require.